Week after week, an application security analyst dismisses the same kind of alert, because the developers know something about their code that the scanner cannot see. The reasoning sits in comments and past decisions, and he wishes the tool would pick it up.

At the time of Anthropic's case study on Semgrep, the cybersecurity company was developing organizational memory features to enhance contextual security. Bence Nagy, Staff Engineer at Semgrep, explained: "We're building systems that learn from developer comments and decisions to understand non-obvious facts about a codebase."

The inputs Nagy named are what developers write and what they decide. Capturing that institutional knowledge is meant to make Semgrep's security assessments more intelligent over time. The case study describes these features as work in development.